**Q: We ship on several native platforms. I assumed the Zoom plugin's Meeting SDK and Video SDK multi-platform guides cover the same four targets. True?**

Three of the four match, but the last differs. In the `zoom-general` skill of the partner-built Zoom plugin (GitHub repository anthropics/knowledge-work-plugins), "Native Meeting SDK Multi-Platform Delivery" covers Android, iOS, macOS, and Unreal, while "Native Video SDK Multi-Platform Delivery" covers Android, iOS, macOS, and Unity. Both guides standardize delivery with shared auth and version controls.

Two mobile frameworks have guides of their own in the same use-case index: "Flutter Video Sessions" builds Video SDK sessions in Flutter mobile apps, and "React Native Video Sessions" builds custom video sessions in React Native.